A florist runs her growth report and the newsletter numbers fail to load because a login has expired. The growth-pulse skill in Anthropic's Small Business plugin treats a Mailchimp expired-login or authorization error as connector health, not missing data. The appendix line should read "Mailchimp: connection needs to be re-authorized — reconnect it in Connectors and rerun," not "no email data." Claude names the fix and continues the pulse without the email views.

One check comes before that line is written. Claude verifies that the error did not come from the plugin's own registration, the manifest key `small-business:intuit-mailchimp`, while the owner's Mailchimp entry is live. If the florist's own entry works, Claude uses it and says nothing about reconnecting.